**Choosing a pre-built Skill by output format**

A quarterly sales tracker, a 2-page report and an invoice template call for different file formats, yet one Claude Messages API request pattern covers all three. Keep code execution on, rewrite the prompt, and pick the matching Anthropic Agent Skill in `skill_id`. The spreadsheet needs `"xlsx"`, the Word report needs `"docx"`, and the PDF invoice needs `"pdf"`. Here is the invoice case in the Python SDK:

```python
response = client.messages.create(
    model="claude-opus-5-6",
    max_tokens=16000,
    container={
        "skills": [{"type": "anthropic", "skill_id": "pdf", "version": "latest"}]
    },
    messages=[{"role": "user", "content": "Generate a PDF invoice template"}],
    tools=[{"type": "code_execution_20260521", "name": "code_execution"}],
)
```